**`@claude` requests in issue and PR comments**

`@claude` is the default trigger phrase for the Claude Code GitHub Action. Once an interactive workflow (one with no `prompt` input) is in the repository, you mention it in an issue or pull request comment followed by a request. That request can ask for an implementation, pose a question, or point to a bug:

```text
@claude implement this feature based on the issue description
@claude how should I implement user authentication for this endpoint?
@claude fix the TypeError in the user dashboard component
```

Claude replies in a comment on the same issue or PR.